`Authorization` now carries either kind of Claude API credential, an API key or an authentication token, in the SDK versions for API version `2026-10-21`. Because the two share that header, an SDK client holds one credential. Python SDK v1, TypeScript SDK v0 and C# SDK v12 behaved differently: a client that had a key and a token sent both, each in a header of its own.

```python
client = Anthropic(api_key=key, auth_token=token)

# Before: sent `X-Api-Key: <key>` and `Authorization: Bearer <token>`
# After:  raises `ValueError`
```